**Four mistaken beliefs about speeding up Claude API conversations**

**"Caching means the conversation isn't sent again."** Prompt caching saves the model from re-reading the prefix, the unchanged start of the prompt. The upload is unaffected: each call carries the full conversation, and the Claude API handles all of it before the model starts. Sending only new messages is the job of a message thread, set through the `thread` field, and it applies from a conversation's second call onward.

**"A thread can be added to any application."** A thread holds some request fields fixed and leaves some features unsupported. An application that changes settings mid-conversation has to be checked against those rules first. A thread also does nothing for a one-call task, which has no later calls to shrink.

**"Reordering a prompt for caching is a harmless refactor."** The right layout is static content at the start with variable content behind it, for example a style guide ahead of the draft to be edited. That move still produces a different prompt from the one you tested, so run your eval (the test set that scores output quality) on the new order.

**"Pre-warming always helps, so turn it on."** Pre-warming fills the cache ahead of a real request. It is billed, and it is worthwhile for latency only when a user is actually waiting on the first request after a quiet spell. A background pipeline that nobody watches gains no visible speed from it.